A translation service might send the same long style guide as its system prompt on every Claude API call. To set a prompt caching breakpoint on exactly that text, the beta Rust SDK (the `anthropic` crate) needs it as a block. Build a `TextBlockParam`, mark it, and pass it as a one-element array through `params.system([system])`. The marking call is `.cache_control(CacheControl::ephemeral())`.

```rust
use anthropic::types::messages::{CacheControl, TextBlockParam};

let system = TextBlockParam::new(style_guide).cache_control(CacheControl::ephemeral());
let params = params.system([system]);
```